# Review comments on a team runbook for `claude --cloud` and `claude --teleport`

The draft runbook covers Claude Code cloud sessions, which run on cloud infrastructure, and the two flags that move work between the terminal and the cloud. Four lines need changes.

> "Authenticate with the team API key."

Both commands require a claude.ai account. With an API key, a Console sign-in, or stale stored account details, they fail with messages such as `Unable to get organization UUID` or `Cloud sessions need a claude.ai sign-in.` Replace the step with `claude auth login` in the shell (or `/login` inside a running session), followed by a retry.

> "`Error loading Claude Code sessions` means the picker is broken."

This is the same sign-in problem, seen when `claude --teleport` runs without a session ID. That wording, like `Couldn't load Claude Code sessions`, predates v2.1.328. The current text is `Couldn't load cloud sessions`.

> "`Branch <name> is not on GitHub` means no session was created."

The session does start, from the point the line names: a pushed commit in the branch's history or the repository's default branch. It lacks uncommitted changes and commits that exist only locally. Example causes are a branch that was never pushed, or one GitHub deleted after its pull request merged. Keep the session if its starting point covers the task. Otherwise, push the branch and start a new session so that it clones the branch.

> "On `Session creation failed`, retry immediately."

That message, or a stall at provisioning, means no VM could be allocated. Capacity is provisioned on demand, so wait a minute before retrying. Add steps to check status.claude.com for incidents and to confirm that the GitHub connection reaches the repository.